The `is_error` field covers tool calls that a developer decides not to execute during parallel tool use in the Claude API. A skipped call still needs its own `tool_result` block, with `is_error: true` and a brief explanation. A typical case is a batch that ran sequentially and hit a failure partway. The computer use tool and browser use tool each define their own exact text for skipped calls.

```json
{
  "type": "tool_result",
  "tool_use_id": "toolu_02",
  "is_error": true,
  "content": "Not executed: the preceding write_file call failed."
}
```